Two engineers at a laundry pickup startup compare notes and find a mismatch. The script that scores their ticket sorter uses one set of request settings, while the live service uses another, so the test numbers describe something customers never touch.

In Anthropic's ticket routing example for the Claude API, the deployment and evaluation functions make matching calls. Both create a Python SDK client with `anthropic.Anthropic()`, keep `claude-haiku-5-5` in a `DEFAULT_MODEL` constant, and send `max_tokens=2048` with `output_config={"effort": "low"}`. Claude Haiku 5.5 suits the job because at `low` effort it handles simple, high-volume requests such as classification. A problem that needs deep subject matter expertise, a large number of intent categories or complex reasoning may call for the larger Sonnet model instead.

```python
client = anthropic.Anthropic()
DEFAULT_MODEL = "claude-haiku-5-5"

message = client.messages.create(
    model=DEFAULT_MODEL,
    max_tokens=2048,
    output_config={"effort": "low"},
    messages=[{"role": "user", "content": classification_prompt}],
)
```